**My script reads a `type` from every entry in `sources` on a Claude Tag channel, and it breaks on `instructions`. Is the response malformed?**

The response is correct: `instructions` has a different shape on purpose. Claude Tag joins the instruction text from every level (channel, workspace, and the organization-wide Slack defaults), so its origin is reported as a list instead of one object. Compare two entries from a channel read with `include_inherited` set to `true`:

```json
"instructions": [{ "type": "slack_default" }],
"reply_mode": { "type": "default" }
```

Here the Slack defaults supply the instructions, and `reply_mode` uses the built-in value. Have your script loop over the `instructions` list and read each item's `type`. This applies to the Claude Tag API, a beta for Claude Enterprise organizations.